**`organization_ids[]` in `GET /v1/compliance/activities`**

The optional `organization_ids[]` query parameter limits the Claude Compliance API activity list to the organizations you name. Each value may be an `org_...` ID or an organization UUID, and one request can hold as many as 20 of them. `GET /v1/compliance/organizations` lists the IDs available to use. A key for the parent organization still never returns per-organization copies of shared activities, such as some sign-ins, even with this filter set.

```
GET /v1/compliance/activities?organization_ids[]=org_...
```